**I've picked how much latitude Claude gets. What do I physically write in the Skill?** *Prose, pseudocode, a finished script? I can't tell which goes with which.*

In an Agent Skill, each degree of freedom, meaning how much room Claude has to choose its own approach, comes with a matching form of instruction.

For high freedom, write text-based instructions, such as a numbered list of things to examine during a code review. For medium freedom, supply pseudocode or a script with parameters, such as a function template that Claude customizes. For low freedom, give a specific script with few or no parameters, such as one exact command to run.

The progression runs from words, to adjustable code, to fixed code, with Claude's room to choose shrinking at each step.